Residents of a housing cooperative meet by video, and the volunteer who maintains their Windows meeting app has three requests: a text chat panel, running captions, and a way for people without computers to phone in. She needs to know which objects carry that information.

In the Zoom Video SDK for Windows, five session and message classes cover it. `IZoomVideoSDKChatMessage` is a chat message. For live transcription, `ILiveTranscriptionLanguage` represents a transcription language and `ILiveTranscriptionMessageInfo` a transcription message. For telephone features, `IZoomVideoSDKSessionDialInNumberInfo` holds dial-in info and `IZoomVideoSDKPhoneSupportCountryInfo` holds phone country info.

The two transcription classes start with `ILiveTranscription` rather than `IZoomVideoSDK`, so a search for the longer prefix misses them. The list appears in the Windows API reference that ships with the partner-built Zoom plugin in Anthropic's knowledge-work-plugins repository.